**Which env vars does the Claude Code diff plugin read?**

Three of them. The `diff` mod, which ships inside Claude Code and provides the `/diff` pane of uncommitted changes, reads environment variables through `$.env.get`, a call on `$`, the engine object passed to every hook function of a mod. The names it asks for are `CLAUDE_CODE_DISABLE_FILE_CHECKPOINTING`, `CLAUDE_CODE_SESSION_KIND` and `HOME`. Those three are the only variables listed for its `env.get` call. Settings are a separate route: the mod reads those with `$.settings.read` rather than through the environment call.